Priya maintains a tutoring company's web app, and her manager wants students to attend their video calls without leaving the app's own pages. Her first idea is to create each meeting through Zoom's REST API and show students the `join_url` link it returns.

The partner-built Zoom plugin for Claude, in the anthropics/knowledge-work-plugins repository, rules that out. Its `zoom-general` skill holds an "SDK vs REST Routing Matrix (Hard Stop)", and the row for embedding a Zoom meeting in an app's UI names `zoom-meeting-sdk` as the correct path. A REST-only `join_url` flow is listed as the route to avoid. A guardrail beneath the matrix adds that when a user asks for SDK embed or join behavior, the work stays in the SDK path. For Priya, the build goes through `zoom-meeting-sdk`.